Merchants on Aisha's marketplace open the helper from a campaign dashboard, then wait while it looks up that very campaign and fetches sales records one after another. Two turn-cutting techniques in Anthropic's "A guide to the anatomy of effective commerce agents" (September 2, 2026) fit her case.

The first is loading likely context up front. When the assistant was opened from a product page or a campaign dashboard, that page's data belongs in the session context. The conversation is likely about it, and answering from context costs no extra turns. The second is parallel tool use, which keeps multiple independent queries from burning additional turns. Aisha prompts the model to call many tools within a turn, then returns the results in one user message as an array of tool results.